Tomás is spending three months getting a new coffee roaster's name in front of people. He is not selling anything directly yet, so he wonders what he can show the founders as proof that it is working.

This is an awareness campaign, and the `campaign-plan` skill in Anthropic's marketing plugin (anthropics/knowledge-work-plugins) lists five success metrics for it. Reach/impressions measures how many people saw the campaign. Brand mention volume tracks the increase in brand conversations. Share of voice compares the brand's mentions with competitors' mentions. Direct traffic counts people coming to the site unprompted. Social follower growth measures audience building.

None of the five depends on a sale, which suits Tomás's goal. He can report how many people saw the campaign and how the roaster's mentions compare with those of rival roasters.